# How to turn on live previews for a Claude Managed Agents stream

Event deltas preview an agent's response text while the model is still producing it. They belong to the Claude Managed Agents beta (beta header `managed-agents-2026-04-01`) and work on the Claude API, Amazon Bedrock, Claude Platform on AWS, and Claude Models on Google Cloud (Anthropic managed).

**1. Pick the stream.** Two endpoints accept the opt-in:

- Session-level stream: `GET /v1/sessions/{session_id}/events/stream`
- Session thread stream: `GET /v1/sessions/{session_id}/threads/{thread_id}/stream`

To watch a subagent's previews, open that subagent's own thread stream, which is where they are delivered.

**2. Add the query parameter.** Put `event_deltas[]` on the request once for each event type to preview. Only `agent.message` and `agent.thinking` are accepted. A different value produces a 400 error, and so does a request carrying more than 100 values.

**3. Protect the brackets from the shell.** A shell treats `[]` as a glob pattern, so quote the URL whenever you build the request there. Percent-encoding the brackets as `%5B%5D` works too. These two request paths ask for the same previews:

```text
"/v1/sessions/{session_id}/events/stream?event_deltas[]=agent.message&event_deltas[]=agent.thinking"
"/v1/sessions/{session_id}/events/stream?event_deltas%5B%5D=agent.message&event_deltas%5B%5D=agent.thinking"
```

**4. Repeat for each connection.** The opt-in applies to one stream connection, so every connection that should receive previews needs the parameter.

In the Python SDK, the event types are passed as a list when the stream is opened:

```python
with client.beta.sessions.events.stream(
    session.id, event_deltas=["agent.message"]
) as stream:
    for event in stream:
        print(event.type)
```